A sports analytics site shows its final match report when the agent posts a closing summary. One evening an editor interrupted the session, the analysis finished anyway, and the page spun forever waiting for a summary that never arrived.

The analysis was a workflow run in Claude Managed Agents (beta), the execution of a dynamic workflow the agent wrote. When a run ends, the agent usually takes a turn on the ending notice. After a `user.interrupt`, that turn might not come. The run itself still reports its end by sending `workflow_run.status_ended`.

The site should treat that event as the sign of completion. From there it has two options: send a `user.message` so the agent takes a turn, or read the run's `result` directly in its own code.